**Rate limits in the TypeScript Agent SDK: which message do I watch?**

Watch for `SDKRateLimitEvent`, which the TypeScript Agent SDK emits when the session encounters a rate limit. Its `type` is `"rate_limit_event"`, and it has no `subtype`, so checking for `type: "system"` will miss it. The details sit in a `rate_limit_info` object. Only `status` is always present there, with one of three values: `"allowed"`, `"allowed_warning"`, or `"rejected"`. The other fields, including the numbers `resetsAt` and `utilization`, are optional, so handle them being undefined.

```typescript
if (message.type === "rate_limit_event") {
  const { status, resetsAt, utilization } = message.rate_limit_info;
  console.log(status, resetsAt, utilization);
}
```